**Six named tools for Google-managed Claude**

The Bash tool, browser use tool, computer use tool, memory tool, text editor tool and web search tool are all included in tool use on Claude Models on Google Cloud (Google managed), which Google operates as part of Agent Platform. Web search should not be confused with web fetch. Web fetch, code execution and advisor are server-side tools that this offering does not support.